Claude Haiku 5.5 (`claude-haiku-5-5`) and Claude Opus 5 (`claude-opus-5`) share one way of turning off thinking, the reasoning that Claude does before it responds. A Messages API request to either model sets the thinking type to `disabled`. The setting has an effort ceiling on both models: it applies only at `high` effort or lower. With the Python SDK, the relevant arguments for Claude Opus 5 are:

```python
model="claude-opus-5",
thinking={"type": "disabled"},
```